# Briefing: "Making Claude a better electrical engineer"

**The publication.** Anthropic published "Making Claude a better electrical engineer" on December 12, 2025. The article describes a joint initiative with Diode Computers to understand and improve how well Claude auto-generates reference designs for circuit boards. A reference design covers the components that a chip needs in order to operate and how they are wired up.

**The partner.** Diode Computers uses AI to design and manufacture custom circuit boards. Its toolchain recasts board design as a software problem, borrowing the techniques that make software engineers more efficient with tools like Claude Code, so that electrical engineers can design boards ready to fab in hours.

**What changed in training.** Once the two companies had a well-defined task and clear criteria for judging success and failure, Anthropic worked with Diode to introduce improvements into the training of Claude Sonnet 4.5 and subsequent Claude models. The goal was better auto-generated reference designs.

**The reported result.** Anthropic ran a blind head-to-head evaluation on a test set of generated reference designs, using Claude Opus 4.1, Claude Sonnet 4 and Claude Sonnet 4.5. It reported that Diode's electrical engineers preferred the Claude Sonnet 4.5 designs 8 out of 10 times.

**Who benefits.** Anthropic says that when it uncovers gaps in Claude's capabilities on domain-specific tasks requiring deep subject matter expertise, it can partner with experts in the field to teach Claude to improve. What Claude learns is encoded in the publicly released models. All users therefore benefit, Anthropic says, whether they work in Claude Code, in claude.ai, or in their own Claude-powered systems and applications.